Opposing counsel has returned a supply agreement, and a junior associate needs to see every edit before a call with her supervising partner. With the Litera connector for Claude, she uploads two or more versions of the document, in her case the draft she sent and the one that came back, and asks Claude to compare them. She receives a redline, meaning a marked-up comparison of the versions, along with a link to review it in the Litera viewer. One condition applies before she tries: Litera comparisons require a Practice of Law Pro or Advanced license. The connector itself is for current Litera customers whose tenant administrator has enabled it and granted entitlements.